`ModeAgent.set_mode` takes a boolean and toggles orchestration mode, the session-level fan-out switch in the Claude API's Python example. The script calls it with `False` between two turns on one agent object:

```python
print(agent.turn(task))
agent.set_mode(False)
print(agent.turn("Briefly summarize what you found above, no fan-out needed."))
```

The exit notice reaches the model with the next user turn, as a mid-conversation system message, which requires a model and platform that support that feature. A single execution thus shows one turn with the mode on and then one with it off.